**DNS TXT checks of domain control in the compliance feed**

Looking for a DNS TXT record is one way a domain name that an organization added gets checked for control, and the Compliance API marks that approach with the `method` value `dns_txt`; the only other value is `unspecified`. The checked name, unrelated to the organization's email domains, sits in `domain`, and the finding sits in `result`. Records of these checks come from `GET /v1/compliance/activities` under the activity type `claude_directory_domain_checked`.